A product manager at an online tutoring company has four feature requests on his desk: a branded picture instead of the tutor's camera, a stylised effect on the video, playback of a recorded lesson, and animated charts drawn by the app. He wonders whether these need four separate mechanisms.

The "Send Raw Video" example in the Zoom plugin of Anthropic's knowledge-work-plugins repository covers all four with one technique, injecting custom video frames into a Zoom Video SDK session. Its listed use cases are a virtual camera with custom content, video filters or effects, pre-recorded video playback, and computer-generated graphics. His requests map onto that list one for one. In each case the application supplies the frames itself, whether they come from a file, a camera or code, and participants see that custom video.